**Q: Just issued a developer key on our LLM gateway for Claude Code. Quickest way to prove it works?**

Send a minimal Messages API request, substituting your gateway's URL, the new key, and a model name the gateway routes:

```bash
curl -sS -w '\n%{http_code}\n' -X POST "https://llm-gateway.example.com/v1/messages" \
  -H "Authorization: Bearer <developer-key>" \
  -H "anthropic-version: 2023-06-01" \
  -H "content-type: application/json" \
  -d '{"model": "claude-sonnet-4-6", "max_tokens": 1, "messages": [{"role": "user", "content": "."}]}'
```

A `200` whose response has a `content` field shows that the key reaches the gateway and that the gateway forwards the request. A `401` points at the developer key, provided the same request already succeeded with your gateway key when you checked model routing: either the developer key is wrong, or it hasn't taken effect at the gateway yet.